**Looking up a Google Cloud project's keys and buckets for Claude**

To see which encryption keys and storage buckets a Google Cloud project has for Claude on Google Cloud's Agent Platform, and what status each region is in, send a GET request to the project's `data_controls` path, filling in `{project_number}` for the project in question:

```
GET /v1/organizations/providers/google/projects/{project_number}/data_controls
```

This call belongs to the beta Organization API of the Claude API, where its name is Get Google-Managed Project Data Controls.